While building a maintenance bot for a multiplayer game server, a Go developer types the model name directly into the agent definition as `Model: "claude-opus-5-6"`. That line has the wrong shape for the call.

For Claude Managed Agents (beta), the Go SDK sets an agent's model through a config struct, `anthropic.BetaManagedAgentsModelConfigParams`, and the model name goes in its `ID` field. An agent is the reusable, versioned definition from which sessions run, and the model is part of it. The corrected creation call reads:

```go
agent, err := client.Beta.Agents.New(ctx, anthropic.BetaAgentNewParams{
    Name: "Server Maintenance Bot",
    Model: anthropic.BetaManagedAgentsModelConfigParams{
        ID: "claude-opus-5-6",
    },
    System: anthropic.String("You are a helpful coding assistant."),
})
if err != nil {
    panic(err)
}
fmt.Println(agent.ID)
```

Inside the struct, `ID` takes the string as it is, with no `anthropic.String` wrapper around it.